**Adjusting individual tools in the Claude Managed Agents toolset**

*I've included `agent_toolset_20260401`. Where do per-tool settings live, and how does an entry say which tool it targets?*

They live in the toolset's `configs` array, spelled `Configs` in the C# and Go SDKs. Claude Managed Agents (beta) uses that array to disable particular built-in tools or override their settings. An entry's `name` identifies its tool, with values such as `bash` or `web_fetch`. An optional `type` field is accepted too, carrying the same value as `name`:

```json
{
  "type": "agent_toolset_20260401",
  "configs": [
    { "name": "web_fetch", "type": "web_fetch", "enabled": false }
  ]
}
```

In C# and Go those two entry fields are `Name` and `Type`.